**Restoring the v0.0.x system prompt in a Python agent**

A Python agent that should keep working with Claude Code's system prompt after leaving the Claude Code SDK has to ask for that prompt by name. Claude Agent SDK v0.1.0 stopped supplying it by default and substituted a minimal one. The request goes into the options passed to `query`: build a `ClaudeAgentOptions` object whose `system_prompt` is a dictionary naming the `claude_code` preset.

```python
from claude_agent_sdk import query, ClaudeAgentOptions

query(prompt="Hello", options=ClaudeAgentOptions(system_prompt={"type": "preset", "preset": "claude_code"}))
```

The messages are read by iterating over the call with `async for`.